**I figured Claude keeps parallel threads isolated automatically. So two local threads in the same repo folder are safe, right?**

Don't count on that. When two threads of a Claude Code project (public beta) work in one folder on your computer at the same time, each can overwrite the other's changes.

If the folder is a git repository, you can separate them. When the **Allow Claude to work in a folder on your computer** card appears, turn on **Worktree** in the folder's options before clicking **Allow once**. That thread then gets a git worktree of its own and doesn't work in the shared folder. If you connect the folder from a terminal, `claude remote-control --spawn worktree` does this for every thread there.